# Worked example: letting a two-job Claude Security workflow run npm tests

A team uses the Claude Security plugin's GitHub Action on pull requests, with two jobs as in Anthropic's sample. In a two-job arrangement, `suggest_patches: later` leaves suggested fixes to the second job, which receives the first job's `report` output as its `report` input and then drafts and posts only the fixes. The default, `true`, includes suggested fixes, and `false` omits them.

Agents that check a fix may run the repository's tests. They do so in a sandbox where downloads and services fail and the home folder is hidden, so the tests cannot fetch packages there. The team therefore installs dependencies in a step before the action, and makes sure that the step changes no tracked file. With the sample's two jobs only the second runs tests, so the install step carries this condition:

```yaml
        if: (github.event.pull_request.head.repo.full_name == github.repository || !github.event.pull_request) && github.job != 'claude-security'
```

Next, auto mode's classifier denies the test command. The team adds an allow rule through `claude_args`, the input whose arguments go to Claude Code after the action's own. The tests also read the job variable `NODE_ENV`, so the team names it in `scan_variables`.

```yaml
      - id: claude-security
        uses: anthropics/claude-plugins-official/plugins/claude-security
        with:
          claude_args: --allowedTools "Bash(npm test:*)"
          scan_variables: NODE_ENV
```

A rule of `Bash(npm run:*)` would not have worked, because it is one of the rules that Claude Code drops. Further names in `scan_variables` are separated by spaces or line breaks, and none of them may name a secret.